After several paralegals ask for the new legal tools, an IT administrator at a company on an Enterprise plan needs three answers: where the tools run, who turns them on, and whether the code is open.

According to Anthropic's Claude changelog, the legal connectors and practice-area plugins are available in Claude Cowork. Enterprise admins enable them in workspace settings, so switching them on falls to him. Both the connectors and the plugins are open source. The connectors are the more than 20 MCP links between Claude and legal software such as document management and e-discovery, and the plugins are the 12 packages of common lawyer tasks, one per legal role. He opens workspace settings, enables them, and points the paralegals to Claude Cowork.